Inheritance in Claude Tag lets a Slack channel with no value of its own take one from elsewhere, such as its workspace. For removal, an inherited "on" weighs the same as `enabled = true` set on the channel: either way, the Claude Tag API usually refuses to remove it. So a Terraform removal normally starts by applying `enabled = false` in the channel's `settings`. A restricted compliance configuration is the exception, and there removal works while Claude is on, so `enabled` shouldn't be changed. The API is in beta and serves Claude Enterprise organizations only.